**Q: I know my way around web analytics. Which analytics cookies does Anthropic run, and who sets them?**

They come from three parties: Anthropic, Google and LinkedIn. Anthropic's first-party pair is `ajs_anonymous_id` and `ajs_user_id`, used for performance and analytics on anthropic.com and claude.ai, with a lifespan of 1 year. Google supplies various Google Analytics cookies, whose domains and lifespans vary.

LinkedIn sets four cookies on anthropic.com and claude.ai. Two are for conversion tracking analytics: `li_giant` (7 days) and `oribi_cookie_test` (the session). The remaining two are listed for analytics: `oribili_user_guid` (1 year) and `ln_or` (1 day).

Anthropic states that analytics cookies are not necessary to deliver its Services; they enhance the Services' performance.